**Q: Did Anthropic add anything to Inference hooks for blocking file uploads? I heard something shipped in late 2026.**

Yes. On December 4, 2026, Anthropic announced file checks for Inference hooks as a beta feature. A file check lets your organization's endpoint deny a covered file upload in claude.ai before Claude stores the file, so the decision comes ahead of storage. "Covered" matters here: the checks apply to files uploaded in chats and classic projects in claude.ai. Anthropic announced the beta for Claude Enterprise accounts, with file checks off by default.